Naming a backup model does not guarantee an answer from the Claude API. A fallback model is able to refuse just as the first model did, and a request can pass through its entire chain with no model accepting it. The application sees that outcome on the final response as `stop_reason: "refusal"`. This reading applies to requests that use server-side refusal fallbacks, the opt-in beta feature for Claude Fable 5.2 (`claude-fable-5-2`) controlled by the `fallbacks` parameter.